`disableDirectMcpSkills`, the managed Claude Code setting for skills from MCP servers other than claude.ai connectors, is unset by default. In that state the skills are off on cloud providers, and off for Team and Enterprise members who sign in to claude.ai with the `/login` command. The default for Team and Enterprise plans changes on January 21, 2027, when MCP skills turn on.